Count limits on the Claude API tool search tool cover both the catalog and the results. On the catalog side, one request can contain at most 10,000 deferred tools, meaning definitions that load only when a search finds them:

```json
{
  "name": "my_tool",
  "description": "Full description here",
  "input_schema": {
    "type": "object"
  },
  "defer_loading": true
}
```

On the results side, a search yields up to 5 matching tools by default. Claude can change that number by setting `limit` in its search input to any integer from 1 to 10,000.